An internal communications manager is drafting the email that opens Claude to the finance and HR departments after a successful pilot. Her draft says only "You now have access," and the ready-made workflows that the pilot group built aren't mentioned.

Those workflows should reach people as Claude plugins, packages of skills (instructions for specific tasks) and connectors (access to tools such as Google Drive or Slack) that are distributed to specific teams or the whole organization. Users who install a plugin and run its skills early learn Claude faster.

Anthropic's advice for this plugin activation push has two parts. Admins should ensure that relevant plugins are available coming out of the pilot, and launch communications should include directions on how to use plugins. She should confirm with the admin that finance and HR plugins are ready, then add those directions to her email.